**`Desktop won't paint this theme`**

An entry that begins `Desktop won't paint this theme` means that the Claude Desktop app refused a Claude Code mod's color theme for the Code tab. The entry appears in the `problems` list of the mod's `makeColors` call, the function that turns a few hex colors into a theme. To see it, ask Claude to run that call; an error thrown by the call points to a broken theme as well. Claude can then repair the theme. If the mod is one you installed, pass along what Claude found to its author.